The `attested_at` field drives three parts of a row 10 mismatch, the case in the Compliance API's daily Security posture check where the response shows an attestation and no matching activity is stored. Combined with the control, it forms the key of the placeholder, the stand-in record. It marks day zero of the 15-day wait. It is also where the Activity Feed re-read begins, inclusive, when you hold no activity for the control; if you hold some, begin at the newest one.